Which column should be the primary key? A backend developer at a seed wholesaler is designing a table for the allow and deny decisions her service makes on employees' Claude requests. Her draft combines the arrival time with a random suffix.

Her service is an AI security server for Inference hooks, the Claude Enterprise-only feature in which Anthropic sends a signed `POST` for each governed request and waits for a verdict. A server that records its verdicts should key the records on the `webhook-id` header, which holds the same value as `request_id` in the request body.

The value is unique for each delivery, and the single retry that Anthropic makes after a failed connection attempt carries it unchanged. A generated key has no tie to the delivery, whereas `webhook-id` gives each delivery one row. She can read it from the header or the body and make that column unique.